A recycling company runs the software that connects Claude to its truck-routing tool on three clusters, all deployed from Git. A developer is writing the runbook for letting Claude reach the private login server.

For a Claude Enterprise MCP tunnel, adding a route to the OAuth authorization server comes with three operational rules:

- Carry out the steps on every cluster or host that runs the tunnel stack, which here means three times.
- With Argo CD, switch off automated sync while doing the steps.
- Before applying the change, confirm that the proxy's server certificate covers the route's new hostname, such as `auth.abc123.tunnel.anthropic.com` for a route named `auth`.

A wildcard certificate, like the one from the setup component, already covers the new name. Any other kind of certificate has to be renewed with one that also covers it.